Handing as much work as possible to AI is not the target in Claude Academy's AI Fluency Framework Foundations course. What the course wants is the partnership between human and AI that works best for a particular task or goal, which can mean a person keeps some parts of the work. Building that partnership, rather than automating everything, is the stated goal of Delegation, the first core competency of AI Fluency.